One overall accuracy figure is all that a travel eSIM seller tracks for its Claude ticket router. Most customers write in English, so weak results for Japanese speakers, or for any one kind of traveler, could vanish in the average.

Two success criteria break the number apart. Multilingual handling assesses how accurately Claude routes tickets in multiple languages. The developer measures routing accuracy per language and aims for no more than a 5–10 percent drop for non-primary languages.

Bias mitigation measures fairness in routing across customer demographics. It calls for regular audits of routing decisions for potential biases, with accuracy kept consistent, within 2–3 percent, across all customer groups.

The tolerance for customer groups is therefore tighter than the one for languages. The developer reports both breakdowns separately and puts the bias audit on a recurring schedule instead of running it once at launch.